**Q: I manage a team split between Madrid, Mexico City and São Paulo. I assumed Claude has one generic "Spanish" and one generic "Portuguese" setting. Is that right?**

A: Not quite. In the Claude web and desktop apps, Spanish appears twice in the list of interface languages: Spanish (Spain) and Spanish (Latin America). Your Madrid colleagues can pick the first and your Mexico City colleagues the second. Portuguese has a single entry, and it is labeled Portuguese (Brazilian), which matches your São Paulo office. Each option is chosen from the "Language" section, reached by clicking the profile icon in the lower left corner. Whichever variant a teammate selects for the interface, that person can still chat with Claude in any language.